At launch, Claude Desktop on third-party (3P) picks up certain credentials from the OS preference store or the registry and keeps them in memory while it runs. The app handles each credential according to how it was delivered, and this read-at-launch handling belongs to values that arrive through managed configuration, for instance `inferenceBedrockBearerToken` or `inferenceGatewayApiKey`.